A person who belongs to two RBAC Groups may not pick up newly written Claude Code managed settings right away. In the Claude Code Managed Settings API (beta, Claude Enterprise only), brand-new settings for a group go to the last position, so members who are also in an earlier group continue with that earlier group's settings until the new group is moved up. Replacing a group's existing settings does not change its position. The list that holds these positions is `rbac_group_order`.